Purchasing credits and turning on auto-reload are both done on the Billing page of the Claude Console, `platform.claude.com/spending/billing`. They let an organization linked to a Claude Max, Ultra, or Team plan resume building after its balance runs out, without waiting for the next monthly API credits. Auto-reload tops up the purchased balance. The Claude plan itself is not a fallback, because API usage is never charged to it.